**A latency tip to apply narrowly**

"Limit the output length with a token cap" appears in general guidance on making Claude respond faster. Taken as a dial to turn down until responses feel quick, it backfires: the cap is enforced by the API without the model seeing it, and each time it fires it costs an answer. The safer reading treats the cap as a last-resort ceiling placed above the needs of healthy tasks. On the Claude API that cap is `max_tokens`, a backstop and not a tuning knob.